The default transcript and composer width in Claude Desktop's Code tab was changed in v1.19367.0 (2026-07-07) to a narrower, more readable column. The change affected the default only. A width that you had already chosen in Settings → Appearance is preserved and is not replaced by the new column.